**Getting Claude Code automation suggestions that fit a project**

A developer who wants to know which hooks, subagents, skills, plugins or MCP servers suit a particular project can have Claude Code study the codebase and propose them. The skill that does this declares `tools: Read, Glob, Grep, Bash` in its frontmatter, the metadata block at the top of its SKILL.md file. It is named `claude-automation-recommender`, and Anthropic ships it inside the claude-code-setup plugin in the GitHub repository anthropics/claude-plugins-official.